Amara, a QA engineer, often sees Claude Code propose exactly the prompt she was about to type. Sometimes she wants to send it untouched, and sometimes she wants to add a test file's name first. She was unsure which key did which.

These proposals are called prompt suggestions, and two keys accept them. Claude Code 2.0.70, released December 15, 2025, added the Enter key as a way to accept and submit a prompt suggestion immediately. Tab still accepted the suggestion for editing. When the proposal is right as written, Amara presses Enter and it is sent at once. When it needs the extra file name, she presses Tab, changes the text and submits it afterwards. Pressing Enter skips that chance to edit.